The original photo files from last year's neighborhood newsletter are gone, and the volunteer editor has only the finished PDF. He wants to see which pictures are inside it and then get them back out. The poppler-utils tool pdfimages works on images embedded in a PDF, and the pdf skill's REFERENCE.md in Anthropic's anthropics/skills repository gives three ways to run it.

To see what is there first, this lists image info without extracting anything:

```bash
pdfimages -list document.pdf
```

To extract the images in their original format, he uses `-all`:

```bash
pdfimages -all document.pdf images/img
```

For extracting all embedded images with metadata, REFERENCE.md gives a version with the `-j` and `-p` options:

```bash
pdfimages -j -p document.pdf page_images
```

Listing first lets him check what the newsletter holds before writing any files.